**Runbook: finding the cloud runs of a Cowork scheduled task (Compliance API)**

A Cowork scheduled task that runs in the cloud does its work inside a remote session, and a Claude Enterprise organization can list those sessions with `GET /v1/compliance/apps/sessions/remote`. The list has no `scheduled_task_id` filter, so the task match happens in your own code.

1. **Filter by the task's creator.** Every run takes place in a session with the same owner as the task. A task that a user created in Cowork therefore yields user-owned sessions, and a `user_ids[]` filter naming that user matches them. The filter accepts 1–10 IDs, which come from the List organization users endpoint. Setting it drops all agent-owned sessions from the results.

```bash
curl --fail-with-body -sS -G \
  "https://api.anthropic.com/v1/compliance/apps/sessions/remote" \
  -H "x-api-key: $ANTHROPIC_COMPLIANCE_ACCESS_KEY" \
  -H "anthropic-version: 2026-10-21" \
  --data-urlencode "user_ids[]=user_01WxYzAbCdEfGhJkMnPqRsTu" \
  --data-urlencode "limit=500"
```

2. **Read every page.** A response holds at most `limit` sessions (100 by default, 500 at most), newest first under the default `order_by=created_at`. Send the returned `next_page` value as the `page` parameter until `next_page` is `null`.

3. **Match on the task ID.** Keep the sessions whose `scheduled_task_id` equals the `trig_` ID you want.

The matched sessions are not a count of runs. A run can start a new session or continue an existing one. A continuing run leaves `scheduled_task_id` unchanged, and the session's `created_at` still shows when the session began, not when the run took place. The field is also `null` whenever no task is recorded, even if a task started or ran in the session. The ID may point to a task that no longer exists, and no session field gives the task's name or schedule.